An old verification date at least tells users the truth about when a skill's author last checked its legal references. A date moved forward with no real check behind it makes an assertion that users will trust. For that reason, Anthropic's legal-builder-hub freshness guide in the claude-for-legal repository ranks repeatedly advancing the date without re-verifying as worse than leaving it to lapse. The field in question is `last_verified` in `SKILL.md` frontmatter.